# Worked example: logging deltas, snapshots and finished blocks in Python

Suppose a command-line tool should print Claude's text live, report each finished content block, and show the complete message at the end. The `MessageStream` from `client.messages.stream()` in the Anthropic Python SDK supplies an event for each step.

```python
from anthropic import AsyncAnthropic

client = AsyncAnthropic()

async with client.messages.stream(
    max_tokens=1024,
    messages=[{"role": "user", "content": "Say hello there!"}],
    model="claude-sonnet-5-6",
) as stream:
    async for event in stream:
        if event.type == "text":
            print(event.text, end="", flush=True)
        elif event.type == "input_json":
            print(event.partial_json, end="")
        elif event.type == "content_block_stop":
            print("\nblock done:", event.content_block)
        elif event.type == "message_stop":
            print("message done:", event.message)

accumulated = await stream.get_final_message()
print(accumulated.to_json())
```

A `text` event appears each time the API returns a text `content_block_delta`. It carries the new piece in `event.text` and everything so far in `event.snapshot`. Midway through a greeting, `event.text` might be `" there"` while `event.snapshot` is `"Hello, there"`.

An `input_json` event is the counterpart for JSON deltas. The new piece is in `event.partial_json`, for instance `' there"'`, and the accumulated JSON is in `event.snapshot`, for instance `'{"message": "Hello, there"'`.

The two stop events mark completed objects. `content_block_stop` fires once a full ContentBlock has been accumulated and exposes it as `event.content_block`. `message_stop` fires once the full Message has been accumulated and exposes it as `event.message`.

The last two lines run after the `async with` block has ended. Calling `get_final_message()` there is allowed because the loop consumed the entire stream while still inside the context manager.